# Glossary of terms for the Access Transparency log

Organizations with Access Transparency enabled get a transparency log from Anthropic, read through the Compliance API. The feature is in beta, and its endpoints and response shapes can change. These are the terms you meet when working with it.

**Origin.** The string that names a log. Each organization has exactly one log, and its origin is `axt.anthropic.com/<your organization UUID>`. It stays the same for as long as the organization exists.

**Leaf.** One entry in the log, made by serializing an event's documented fields deterministically. An event becomes a leaf at the point it is eligible for the Activity Feed, and the feed serves it only after that append.

**Checkpoint.** A short text document with three statements: the origin, the log's current size, and the root hash of the Merkle tree, which commits to every leaf. Anthropic publishes a new one each time the log grows. At least one of the log's signing keys signs it, and possibly several.

**Inclusion proof.** Evidence that one particular event sits at its position under a given checkpoint.

**Consistency proof.** Evidence that a newer checkpoint extends an older one you saved purely by appending, which means nothing was removed or changed between the two.

**Entry bundles.** The part of the log that holds every leaf. An inclusion proof vouches only for an event you were served and cannot show that the feed listed everything, so entry bundles are where you read the complete set of committed events.

**C2SP tlog-tiles.** The open specification the log follows. It serves a log as signed checkpoints plus static, cacheable tiles of hashes and entries, which lets clients fetch hashes and compute every proof on their own. Tools written for the standard can parse this log's checkpoints, tiles, and proofs.